Your Anthropic organization ID, such as `8a3f2c1e-5b7d-4e9a-a1c6-2f4e8d0b7c35`, is also the name of a folder in a Google Cloud bucket used for Enterprise Frontier Safeguards (beta) customer-owned storage. Treat its contents as untouchable: don't add, change, move or delete objects in it, because doing so can lose data or end Anthropic's access. A single exception covers your team's response files, which belong under `review-responses/` within that folder.